**Diagnostics only blamed our system prompt, so I can tell the team our tools and history are clean, correct?**

That conclusion goes too far. When cache diagnostics on the Claude API compares two consecutive requests, `cache_miss_reason` names the earliest divergence and nothing after it. A `system_changed` result shows that `system` differs, while a reordered `tools` array or an edited entry in `messages` might be hidden behind it.

Work through it one step at a time. Make the system prompt a byte-stable constant, run the conversation again with `diagnostics.previous_message_id` set to the prior response's `id`, and read the new result. A different type such as `tools_changed` or `messages_changed` may surface next, and you then fix that one in turn.